**Q: My prompt says "leave the salary out if the job ad doesn't give one," yet the schema makes `salary` a required string. Is that a problem?**

It is, because the prompt permits a reply that the schema has no place for. A Claude API structured-output schema should accommodate every possible reply, so allow `null` wherever the prompt allows a missing value:

```json
{
  "type": "object",
  "properties": {
    "salary": { "type": ["string", "null"] }
  },
  "required": ["salary"],
  "additionalProperties": false
}
```

On Claude Opus 5.6 and Claude Sonnet 5.6, write it this way and avoid OpenAPI's `nullable`, which returns a 400. Those models end with `stop_reason: "schema_enforcement_failed"` when output never matches. Resending rarely helps if the input lacks a required value or is a case the schema can't express, so log such a request or pass it to a person.